A reviewer may not know whether a coverage topic is handled in a National Coverage Determination (NCD), a Local Coverage Determination (LCD) or an Article. For that situation the CMS Coverage MCP connector has a single search that spans all three kinds of document. The tool reference of the Prior Authorization Review Skill in Anthropic's anthropics/healthcare repository suggests it as a good place to start and names it `cms_search_all`.